**What are the three loose files at the top of a hillclimb directory?**

*Poking around `.claude/hillclimb/<flow>/` after a few rounds on my Claude app. What are the files next to the folders, and which should I read for a summary?*

Read `narrative.md`. It is a model-authored running executive summary of the `/claude-api hillclimb` loop, rewritten after every round. The three files are:

```
_state.json    # loop state plus report config
metrics.md     # free-text markdown rubric
narrative.md   # running executive summary
```

`_state.json` holds both where the loop stands and how the report is configured. `metrics.md` explains in free-form markdown what each metric means, and the full report viewer renders it.